**How do I remove Claude from my iPhone?**

*New to iPhones and I want to take the Claude app off. What are the steps?*

To uninstall Claude for iOS, press and hold the app on your home screen until the menu options appear. Select "Remove App", and then, from the next set of options, select "Delete App". One warning before you do it: if you have an active paid Claude subscription, deleting the app does not cancel it automatically. The subscription has to be canceled separately, using the Claude Help Center's instructions for canceling a paid Claude subscription.